An operations director wants to deploy a tool that scores incoming warranty claims, and the general counsel asks her how often it gets things wrong. She isn't sure what else she will be asked about mistakes.

The intake of the aia-generation skill sets out the questions. This skill, part of the AI Governance plugin in Anthropic's claude-for-legal repository, structures an AI impact assessment, and it has Claude cover accuracy and failure in three parts. First comes the system's known or estimated error rate, along with what testing has been done. Second is what happens when the AI is wrong: whether the error is surfaced, logged and corrected. Third is whether bias testing has been done, and against which demographic groups. Claude gathers these answers conversationally before writing anything, so she can come prepared with test results and a description of how errors are handled.